**Q: I keep seeing CLAUDE.md mentioned alongside Claude Code. What goes in that file, and is it something each developer keeps to themselves?**

A CLAUDE.md file documents repository conventions, environment setup and project-specific behaviors for Claude Code, Anthropic's agentic coding tool. On sharing, Anthropic's article "How to scale agentic coding across your engineering organization" says the value of these files grows when they are shared systematically across teams. One way it recommends doing so is checking a CLAUDE.md file into the repository root, so that everyone working on the project inherits the same configuration and context automatically. The article also lists building CLAUDE.md files that capture coding standards and project-specific context as an activity for a pilot group.